**Reference: measuring waits across the SDLC**

"Find your bottleneck" is Step 2 of Anthropic's December 17, 2026 article "The path to an AI-native SDLC: where and how to start". The step should end with one identified bottleneck in the software development lifecycle (SDLC), and that bottleneck should have an owner and a baseline.

The team first identifies the path its work takes from idea to production. It then gathers data from the last month to three months at each stage, using these intervals. PR means pull request, and CI means continuous integration.

| Stage | Measure the time from… | Data source |
|---|---|---|
| Plan | Request created → requirements approved | Tracker |
| Design | Requirements approved → spec approved | Tracker or design docs |
| Build and test | Ready to build → PR ready for review | Tracker and PR history |
| Deploy: CI | CI triggered → final result, including queue time and reruns | CI history |
| Deploy: review | PR ready for review → required approvals complete | PR history |
| Deploy: release | PR merged → live in production | PR history and deployment logs |
| Maintain | Problem detected → fix live in production | Incident tracker and deployment logs |

Build and test share a single measurement, while Deploy is split into three separate ones for CI, review and release. With the numbers in hand, the team picks out the stage with the longest wait. The article adds a condition: that stage needs a willing owner who has time reserved each week.